**Q: I figured Claude's list of beta and research preview features would be developer stuff only, mostly research previews. What does it actually cover?**

It is broader than developer tooling, and the statuses aren't what you guessed. The table in the Claude Help Center article "Available beta and research preview features" spans seven categories: API and developer, Claude Code, Artifacts, Enterprise admin, Connectors, Projects and Meetings. Every entry in it carries the status Beta, and none is marked research preview. Beta is the label for features that are further along in development and stable enough for regular use while Anthropic continues to refine them. Appearing in the table doesn't mean a feature is on every plan, so check the feature's linked article to see which plans support it.